**Is skipping the Linked billing review something earned by an app's track record, or does it depend on how our customers pay?**

Neither. What counts is how your own organization, the app's owner, pays for its API usage. Anthropic skips the review when it invoices your organization and your organization doesn't buy prepaid credits, an arrangement called invoiced billing. In that case the app is live as soon as it's published from the Claude Console, provided client authentication was set up first.

An organization that buys prepaid credits follows the standard route: it proves its domain, publishes, and Anthropic reviews the app. On either route, the app begins in testing with the same test user and spend cap rules. Linked billing is part of Claude Platform OAuth, which is in beta.